A school district's Mac administrator noticed that several machines had not restarted Claude Desktop to finish an update. Each of them had a locked keychain.

Claude Desktop v5.11492.0 (2026-11-12) changed how two managed configuration keys, `autoUpdaterEnforcementHours` and `installedUpdateEnforcementHours`, governed the update restart on macOS. With no number set, the restart also waited while the keychain was locked, for up to 72 hours. With a number set, a locked keychain did not delay it.

The district had left the keys without a number, which explained the wait. The administrator had two choices. Leaving things alone meant accepting a delay of up to 72 hours on Macs with a locked keychain. Setting a number of hours meant that the keychain's state no longer held the restart back. The change was described for macOS only.